`claude -p` and the Claude Agent SDK are both covered by the monthly API credits on Max, Ultra, and Team plans, under two conditions. You must run them yourself, and you must use an API key from the Claude Console organization linked to your plan. Usage that meets both conditions is billed as Agent SDK usage, which the credits pay for. Signing in with your Claude plan instead of using that key leaves the credits untouched.